**Pre-launch checklist: availability and data handling for Claude code execution**

Use this list before shipping a feature that sends Messages API requests with the code execution tool, which runs Claude's Bash commands and file operations in server-side sandbox containers. Each item gives the platform fact to check your design against.

- [ ] **The platform is one of the four that offer the tool.** These are the Claude API, Claude Platform on AWS, Claude Models on Google Cloud (Anthropic managed) and Microsoft Foundry (hosted on Anthropic).

- [ ] **Model choice is not blocked.** The code execution tool is available on every model through the Messages API, so picking `claude-opus-5-6` or `claude-sonnet-5-6` does not affect whether you can include it.

- [ ] **The design does not assume zero data retention.** Calls to `/v1/messages` with the `code_execution` tool are not eligible for it. The reason is tied to the container, whose data is retained for up to 30 days.

- [ ] **The design does not assume HIPAA eligibility.** For `/v1/messages` with the `code_execution` tool, that status is also "Not eligible".

- [ ] **The 30-day period is understood to cover everything in the container.** It applies to all data processed there: files you uploaded, artifacts produced during execution, and outputs.

- [ ] **Files API output has an owner.** Files that code execution creates in the Files API are outside the 30-day period. They last until you delete them, so decide who or what deletes them and when.

The last two items describe different clocks for the same request. A chart generated today may have its container data gone within 30 days while the copy in the Files API is still available for download.